Half of the calls to Claude in a catering quote generator pass a bare symbol for the tier setting, and the other half pass a long constant. A new Ruby hire, asked to make them consistent, worries that the two send different things.

They carry the same value. In the Anthropic Ruby SDK, the `service_tier` parameter of `anthropic.messages.create` takes either `Anthropic::MessageCreateParams::ServiceTier::AUTO` or the literal `:auto`, and the constant is `:auto` at runtime. The difference lies in typing. The constant keeps its tagged type, which Sorbet's `T.reveal_type` reports as `T.all(Anthropic::MessageCreateParams::ServiceTier, Symbol)`.

```ruby
anthropic = Anthropic::Client.new
anthropic.messages.create(
  max_tokens: 1024,
  messages: [{role: "user", content: "Draft a quote for a lunch for 40."}],
  model: Anthropic::Model::CLAUDE_OPUS_5_6,
  service_tier: Anthropic::MessageCreateParams::ServiceTier::AUTO # or :auto
)
```

If the team wants that type information preserved, the hire should standardize on the constant. Either spelling is permitted.